To find out which workspaces a given service account belongs to, put that account's ID into the request path and send a GET request to the Claude API. The ID is a string, and it fills the path parameter named `service_account_id`:

```
GET /v1/organizations/service_accounts/{service_account_id}/workspaces
```

The response is the list of that account's workspace memberships. This operation is named List Workspaces For Service Account, and it works with an `org:admin` OAuth access token, not with an Admin API key.